**Post-incident write-up: a hand-edited spreadsheet was replaced by a download**

*System.* A Rust batch tool uses Anthropic's Rust SDK to fetch files that Claude created through the Files API and saves them into a shared project folder.

*What happened.* An analyst kept a manually corrected `summary.csv` in that folder. One evening the tool fetched a Claude-created file that happened to carry the same name, and the analyst's version was gone the next morning.

*Cause.* The tool used the downloaded file's own name as its destination. Saving such a file takes two fallible, awaited steps chained together: `download(file_id)` fetches the file by its ID, and `save_to(path)` writes it to disk. The second step overwrites whatever already sits at `path`. Because the name came from the file, the tool had no control over which local file it replaced.

*Fix.* The destination is now built by the tool itself, from a job number that it owns:

```rust
let path = format!("out/job-{job_number}.csv");
client.files().download(file_id).await?.save_to(path).await?;
```

A second run with the same job number still overwrites the earlier output, but that is now a collision the team chose and understands.

*Checked and ruled out.* One theory blamed a missing opt-in header. The Files API in the Rust SDK needs no beta header, and every file operation is reached through `client.files()`, so configuration played no part.

*Follow-up.* The team reviewed the remaining methods on `client.files()` for a later housekeeping command. Besides `upload` and `download`, it offers `list`, `retrieve_metadata` and `delete`.